An engineering lead, Hannah, hears three complaints about Claude Code at a team retro. One developer is tired of running the formatter by hand, another worries about dangerous commands slipping through, and a third retypes project context each morning. She asks whether one feature addresses all of them.

According to Anthropic's December 11, 2025 article on configuring hooks, Claude Code hooks (shell commands that run automatically on session events) solve exactly three categories of problems. They eliminate repetitive manual steps: a PostToolUse hook runs the formatter, and a PermissionRequest hook auto-approves npm test. They enforce project-specific rules automatically, such as blocking dangerous commands or validating file paths, with guardrails that run every time rather than only when someone remembers to check. And they inject dynamic context, for example a SessionStart hook feeding Claude the git status and TODO list.